`zoom_video_sdk_api.h`, `zoom_video_sdk_interface.h` and `zoom_video_sdk_delegate_interface.h` are the first three core headers of the Zoom Video SDK for Windows, as listed in the partner-built Zoom plugin's API reference. The first declares `CreateZoomVideoSDKObj` and `DestroyZoomVideoSDKObj`. The second declares `IZoomVideoSDK`, the SDK's singleton entry point, and the third declares `IZoomVideoSDKDelegate`.

```cpp
#include "zoom_video_sdk_api.h"              // CreateZoomVideoSDKObj, DestroyZoomVideoSDKObj
#include "zoom_video_sdk_interface.h"        // IZoomVideoSDK
#include "zoom_video_sdk_delegate_interface.h" // IZoomVideoSDKDelegate
```